**The number 64 keeps coming up around Claude project tags. Is that per request, per org, or per project?**

It's two separate limits that happen to share a number in the Admin API's project tags beta. One applies per request: a single call that sets a project's tags can name up to 64 tag keys, and keys that you are removing count toward that total. The other applies per organization, which can have up to 64 active tag keys.

Neither is the per-project cap, which is 16 tags after a request. The value lists have their own ceiling too: each tag key's list can hold up to 250,000 active values.